A developer who wants to shape how Claude Haiku 5.5 responds should write that guidance into the prompt. Prompting takes the place of sampling settings for this model. In practice, a Messages API request being ported from an older Haiku version needs three fields deleted if they are present, and those fields are `temperature`, `top_p`, and `top_k`.